A short trial with the real user is one element of a method for improving something that already works. Four others go with it: folding scattered tools into one, deciding from each old check's record whether it stays or goes, cutting steps while providing a sensible default and clear feedback, and using the user's own numbers to price the clunky path against the better option. These five elements are the approach that the Claude marketplace listing describes for "What If the Refiner Built This", a plugin by Lex from SigmaStudioz.